**Only the Models endpoints refuse my requests. Everything else works.**

*My client sends our API key and a Linked billing customer's OAuth token together. Is Models just stricter?*

The refusal is the visible symptom, and the calls that succeed are the bigger problem. When a Claude API request carries both an API key and a customer's access token, the key wins. The API authenticates with the key, so those requests aren't limited to that customer, which was the purpose of the per-customer token in Linked billing (Claude Platform OAuth, beta). The Models endpoints are the exception: a request there with both credentials can be refused.

Send one credential. Over HTTP, put the token in the `Authorization` header as a bearer token and leave out `x-api-key`.